**Knowing which session and folder a Claude Code hook ran in**

A consultant juggles several client repositories in Claude Code. He wants one script to record which session and which folder each action came from, and also to tell a fresh start from a resumed conversation.

The JSON that Claude Code passes on stdin to a hook, a shell command run at a lifecycle event, already carries this. Every event includes common fields such as `session_id`, a unique ID for the session, and `cwd`, the working directory when the event fired. Each event type then adds data of its own. A `UserPromptSubmit` hook receives the `prompt` text. A `SessionStart` hook receives a `source` whose value is `startup`, `resume`, `clear`, `compact` or `fork`.

His `SessionStart` script can pull out all three values:

```bash
jq -r '.session_id, .cwd, .source'
```

`session_id` and `cwd` work in any event, while `source` and `prompt` are event-specific.